# Questions about Claude Code subagents after their work ends

**Can Claude go back to a subagent that has already finished?**
It can address one by name. In a session that was started with agent teams enabled, Claude is able to set a `name` parameter on the Agent tool call that spawns the subagent, sometimes without asking you. Afterward it can message or resume the subagent using that name.

**Does naming have side effects?**
Yes, in interactive sessions with agent teams enabled. A named subagent spawned from the main conversation starts as a teammate instead. Only two things avoid that: the call being a fork, or the call itself passing `isolation`. Setting `isolation` in the subagent's frontmatter isn't enough, and the resulting teammate uses the main session's working directory.

**The background subagent's turn is over, so why is its command still going?**
A background subagent is allowed to leave a background Bash or PowerShell command running beyond its turn. Claude Code sends that subagent a notification once the command ends.

**Why does a subagent I stopped still show below the prompt input?**
Rows for stopped or failed background subagents linger in that panel for 30 seconds. Selecting the row and pressing `x` removes it right away.

**Is the transcript lost once a subagent leaves `/tasks`?**
Not always. From Claude Code v2.1.319 onward, some can be reopened. Run `/tasks` in the terminal, and use the key labeled `go back` if you land in a detail view. Then open **Earlier in this session** and press `Enter` on the subagent you want.